"Where do I actually attach the access?" asks the developer of a fitness-coaching app. She has read that permissions are checked on a workspace, so she has been looking for a place on the workspace to assign a role to her workout-plan service.

Claude Models on Google Cloud (Anthropic managed) separates the two locations. Access runs through Google Cloud IAM, and roles (bundles of permissions) are granted on the Google Cloud project. The permissions inside a role are then checked either on a workspace or on the Anthropic organization.

Her service only sends messages, and `messages.create` is a permission on workspace resources. She grants `roles/claude.user` on the project. A permission such as `usageAnalytics.list` is checked on the Anthropic organization instead. Among the predefined roles only `roles/claude.admin` carries it, and that role is also granted on the project.